Hardcoding a key is unnecessary when trying Claude Managed Agents on a development machine. The Anthropic Python SDK can pick up credentials from `ANTHROPIC_API_KEY`, from `ANTHROPIC_AUTH_TOKEN`, or from a profile created by `ant auth login`. Passing `api_key="your-api-key"` to the constructor is appropriate only if one particular key must be injected. For ordinary local work, the line to write is `client = anthropic.Anthropic()`, with no arguments.